To replace partner file exchange over FTP with an API that delivers real-time updates, a team might give Claude Code the instruction "Convert this FTP-based file exchange protocol to a REST API design that supports real-time updates." That prompt appears in a sample scenario in which a logistics company moves its partner integration from a Bash system to a REST API platform written in TypeScript. The scenario is the integration modernization example in Anthropic's Code Modernization Playbook.